The declared quality-reference cell is the sanctioned way to buy information outside the model×effort walk of an eval-driven Claude cost-reduction search. A cell is a pairing of a model with an effort level, and the walk probes cells until it stops itself with the incumbent (the current best cell) as its answer. Past that point, probing additional cells "to be sure" is ruled out. A team that wants evidence the walk did not supply gets it through the quality-reference cell.